**I'm looking at the Zoom plugin in Anthropic's knowledge-work-plugins GitHub repo. Was its React Native Meeting SDK skill written only from Zoom's web docs, or did it draw on an actual SDK release too?**

It drew on both. The React Native Meeting SDK skill in the partner-built Zoom plugin, a Claude plugin for planning, building, and debugging Zoom integrations, names a local archive analysis of version 6.7.2 of the Zoom Meeting SDK React Native package among its primary sources. Two Zoom web resources are listed with it: the React Native Meeting SDK docs at https://developers.zoom.us/docs/meeting-sdk/react-native/ and the React Native modules reference at https://marketplacefront.zoom.us/sdk/meeting/reactnative/modules.html. The package release behind the skill's analysis is therefore 6.7.2.